**Leaving a stream loop early on a threaded conversation**

Code that reads a streamed Claude reply sometimes exits as soon as it has what it needs, for instance after the first paragraph. On a conversation run through the SDK helper for message threads (beta, Messages API), that early exit has to include closing the stream, so the next turn can use the thread. Reading all the way to the last event serves equally well. Whichever path the code takes out of the loop, including an error path, a turn streamed through the message thread helper should end fully read or closed.